**`/desktop` and `claude --desktop` with an API key or Console account**

`/desktop` and `claude --desktop` became available to Claude Code users signed in with an API key or a Console account in version 2.1.347, dated December 14, 2026. The slash command copies your session to Claude Desktop, and it asks you before making that copy.

```
/desktop
claude --desktop
```